**Will installing again under the same name just add a second tunnel stack?**

*I figured that running the Claude Enterprise MCP tunnel setup twice would give me two stacks side by side. Another team's install already goes by `mcp-tunnel`.*

Don't count on getting two. Reusing the name `mcp-tunnel` when an install already has it can replace the stack that is running, which here is the other team's. Leave their install alone, and choose a different name for yours, such as `mcp-tunnel-3`.

Use the new name wherever a step or command says `mcp-tunnel`, but only for your new install. If you deploy with Helm, notice that `mcp-tunnel-3` still contains `mcp-tunnel`, which a Helm release name for this stack should keep.